**Knowing that real runners are covered**

Before calling a move to the Agent Proxy finished, look at a Claude Code self-hosted runner launched by your fleet or `spawn-runner` hook and confirm that its tag, account, or labels match what the rule selects. Two verifications come ahead of that one. The token check is first, and it is skipped for a runner that registers directly. A test from a throwaway runner follows, along with the inbound and outside firewall checks. These three close the switch to the runner egress rule; the self-hosted proxy is in public beta.